A data engineer named Tomás hid last week's migration conversation from his Claude Code session list, assuming it was now put away safely for good. Then he ran `claude --continue` in that directory and was surprised that an older conversation opened.

Both assumptions need adjusting. Tomás archived the session from the session picker, the list that `claude --resume` opens. When feature-flag fetching is on, `claude --continue`, which normally reopens the most recent session in the current directory, passes over an archived session. It stays skipped until he unarchives it (`Ctrl+S` to show archived sessions, highlight it, `Ctrl+E`) or sends it a message.

Archiving also offers no protection from cleanup. The transcript, the local file holding the conversation, is still deleted under Claude Code's retention sweep rules. To keep a readable copy, Tomás can resume the session and run `/export`.